A junior analyst worried that her prompts were too short and that she needed to tell Claude which spreadsheet to open for each question. Anthropic's demo of Claude Opus 5.5 shows otherwise. At a hypothetical retail company, revenue growth had slowed, leadership had four theories, and an analyst had a folder of store sales spreadsheets, off-site PDFs, and other files. With Opus 5.5 at Medium effort, the prompt read, roughly:

"Growth slowed a lot this year. Leadership has a couple of theories about why; they're in [my manager's] note. Everything I have is in the uploaded folder. Please test each of the four theories against the data and tell me which ones hold up."

It doesn't tell Claude to think hard or which file fits which theory. It states the goal and the final output and leaves the approach to Claude.